# How to move beta user profiles code to Anthropic Go SDK 2.19.0

Version 2.19.0 of the Anthropic Go SDK (2026-12-07) reshaped the beta user profiles resource. It stopped sending a beta value by default, and its fields became those of the generally available resource plus `policy_attestations`. The enrollment URL method stayed. A beta value is a dated identifier passed with a request, such as `platform-efs-attestation-2026-11-05`.

**Step 1: replace the removed fields.**

| Removed in 2.19.0 | Use instead |
|---|---|
| `trust_grants` and its type | `programs` |
| `external_id` | `external_user_details.reference_id` |
| `external_user_onboarded_at` | `external_user_details.onboarded_at` |

**Step 2: drop the older beta values.** Search the code for `user-profiles-2026-08-18` and `user-profiles-2026-09-04`. As of 2.19.0, a request that passed either one got that older format back, and the SDK's types did not describe it.

**Step 3: pass the attestation beta where it is needed.** Both reading and writing `policy_attestations` required the beta value `platform-efs-attestation-2026-11-05`. Each value in `policy_attestations` was an object, and null withdrew it.

**Step 4: leave the eligibility list calls alone.** The release added three eligibility list methods: list, retrieve and download. These methods sent `platform-efs-attestation-2026-11-05` themselves, so the caller did not have to supply it.

**Step 5: adopt the other new fields as needed.** Besides `programs` and `policy_attestations`, the resource gained `enforcement_status` and `enforcement_actions`, and listing user profiles gained a filter on enforcement status.